The Pinterest Ads by Markifact plugin, listed in the Claude marketplace, does its building work through Markifact's Pinterest Ads MCP. According to the listing, that MCP builds campaigns and ad groups, along with ads in three formats: image, video and carousel. The listing attaches a condition to this work in its own words: "Every change waits for your approval."